# What Blocks an RFQ in the supplier-quote-request Skill

The `supplier-quote-request` skill belongs to the Claude for Manufacturing plugin in the GitHub repository anthropics/claude-plugins-official. It builds the request-for-quote (RFQ) package that a plant sends to suppliers. Some problems halt that work outright, and others only change how it proceeds.

The first hard stop is a revision mismatch. If the drawing revision in the document library differs from the revision in the ERP, the skill blocks. It calls this mismatch "The failure mode this skill exists to prevent." A part that has no drawing at all is a different case. A commodity or catalogue item is not blocked, and the skill instructs Claude to switch to a specification-based request.

Restricted technical data is the second stop. When ITAR or export-controlled data is in scope, a blocking gate applies before the package is assembled. Claude is told not to assess supplier eligibility itself and to route the matter to its owner.

A missing ERP connection also leads to a block. The skill runs on an uploaded drawing and pasted quantities with no connector, but without NetSuite or Infor M3 there is no item-master revision to check against, so the comparison cannot clear. It is reported as unverified, and the package is treated as blocked until someone confirms the revision. In that situation the skill asks for usage volumes directly and takes candidate suppliers only from the Plant context approved table, by ID.

Varying quality clauses call for disclosure and are not one of the hard stops. When the same part carries different clauses for different customer programs, the skill has Claude surface the variation and leave the clauses unmerged, on the grounds that merging fails in both directions.